**What one eval case costs, term by term**

Two terms at most make up the price of a case while hill-climbing a Claude-powered app with `/claude-api hillclimb`. The first multiplies the row's model by its token usage:

```json
"model": "claude-opus-5-6",
"usage": {"input_tokens": 1200, "output_tokens": 480}
```

The second, `judge_model` × `judge_usage`, applies only if the `results.jsonl` row has those keys. A model name copied from config could leave an outdated rate in place after a swap, so the runner takes `model` from the response. The derived total is called `cost_usd`.